**When and where do staged files have to land?**

*Newbie question. My launcher knows which S3 object a session needs. Does it matter at what point I copy it into the sandbox, and which folder should it go in?*

Both matter. For a Claude Managed Agents (beta) self-hosted sandbox, session-specific files belong in the working directory, and they must be there before any tool runs. In practice, your spawn script or `--on-work` handler retrieves the session, reads the S3 path from `metadata`, and finishes the copy first. If the sandbox runs the Python SDK worker constructed as `EnvironmentWorker(client, workdir="/workspace")`, the working directory is `/workspace`. Anthropic doesn't mount files into self-hosted sandboxes, so the platform won't supply the file if your staging step is late or skipped.